**Does Anthropic host the "AI security server" in Inference hooks? I figured it was a managed scanner that we'd just enable.**

Anthropic doesn't run that piece. In Inference hooks, a Claude Enterprise feature, the AI security server is an HTTPS service that your organization operates or that your security vendor operates for you. Governed prompts are routed through it before inference runs, and it returns an allow or deny verdict for each one.

The work splits between two groups. Developers build the server that evaluates each request. Security and compliance teams use Inference hooks to enforce data policies inline, meaning the policy is applied while the request is in flight, before the model receives it.